Amazon Bedrock differs from Claude Platform on AWS in who governs data retention, though both are AWS routes to Claude.

- **Amazon Bedrock:** the cloud provider is the data processor, and Bedrock's data retention and compliance policies describe its controls.
- **Claude Platform on AWS:** the first-party Claude API retention policy applies. Zero data retention (ZDR, meaning Legacy ZDR) is available on request through an Anthropic account representative, and HIPAA readiness is available subject to that platform's requirements.